**Runaway builds and the 15-minute WebFetch cache in Claude Code**

A runaway build can stall a Claude Code session. On Linux, release 2.1.233 offered a guard against that: memory cgroup support for commands run by the Bash tool, which users must opt into through `CLAUDE_CODE_TOOL_MEMORY_LIMIT`. Fifteen minutes remained the default time to live (TTL) for the session URL cache used by WebFetch, but that release made the value configurable with the environment variable `CLAUDE_CODE_WEBFETCH_CACHE_TTL_MS`.